**Handing tools to the runner: four argument patterns**

Anthropic's SDK tool runner, in beta, executes the tools that Claude calls. It therefore needs to receive those tools when it is created, and the SDKs accept them in different positions.

| Pattern | SDKs |
|---|---|
| A `tools` parameter | Python, TypeScript, PHP, Ruby |
| One `.addTool(...)` call per tool | Java |
| Second argument of `ToolRunner`, following `MessageCreateParams` | C# |
| First argument of `NewToolRunner`, ahead of `BetaToolRunnerParams` | Go |

Ruby shows the most common pattern. The array holds instances of the tool classes, which here are subclasses of `Anthropic::BaseTool` defined elsewhere.

```ruby
runner = client.beta.messages.tool_runner(
  model: Anthropic::Model::CLAUDE_OPUS_5_6,
  max_tokens: 1024,
  tools: [GetWeather.new, CalculateSum.new],
  messages: [{role: "user", content: "Weather in Cairo, please. Also 7 + 9."}]
)

all_messages = runner.run_until_finished
all_messages.each { |msg| puts msg.content }
```

The last two lines print the content of each message the runner returned.

Go puts the tools in front, as a `[]anthropic.BetaTool`. In this fragment `params` is an `anthropic.BetaToolRunnerParams` value and `ctx` is a `context.Context`.

```go
runner := client.Beta.Messages.NewToolRunner(
	[]anthropic.BetaTool{getWeather, calculateSum},
	params,
)

finalMessage, err := runner.RunToCompletion(ctx)
if err != nil {
	log.Fatal(err)
}
for _, block := range finalMessage.Content {
	if textBlock, ok := block.AsAny().(anthropic.BetaTextBlock); ok {
		fmt.Println(textBlock.Text)
	}
}
```

`RunToCompletion` produces a message and an error, and the error is checked before the content is read.

Rust is missing from the table because its SDK includes no tool runner. A Rust program handles tool calls and tool results in a manual loop.